Xero's plugin for Claude, according to its Claude marketplace listing, "surfaces real-time financial summaries." The listing attaches three features to those summaries: flexible date ranges, year-over-year comparisons, and links back to Xero for deeper analysis. A user therefore gets a summary inside the Claude conversation and can follow a link into Xero itself when the question calls for a closer look.